A meal-planning app has run on `claude-sonnet-5-5` for weeks with no code for declined requests. Its developer reasons that the team never opted in to any screening, so none applies.

That reasoning is wrong. Claude Platform runs safety classifiers, which are checks on requests and responses, and classifier refusals are always on in both the Messages API and Managed Agents. On the Claude API, their status is Available for the Messages API and Beta for Managed Agents. Each API covers only select models, and Claude Sonnet 5.5 is on both lists.

The meal planner therefore needs a refusal branch. In the Messages API, it checks whether `stop_reason` is `refusal` before reading the content. If the team later adopts Managed Agents, it treats a turn as refused when the idle event's `stop_reason` or `stop_details` has the type `refusal`.